Two brothers try the same terminal shortcut for attaching a remote tool server to their Claude accounts. Mateo freelances on a Pro plan, Diego works at a company on a Team plan, and both run Claude Code v2.1.330. They want to know whether that version is recent enough.

The command is `claude mcp add --web`, which puts a remote MCP server on a claude.ai account as a connector. Its minimum version depends on the plan. For Pro, Max, and Ultra, Claude Code v2.1.330 or later is enough, so Mateo is covered. For Team and Enterprise, the minimum is v2.1.332, so Diego has to update first.

Both of them also need a claude.ai login in Claude Code. Running `/status` inside a session shows which authentication method is active.